**`@Claude !fast` in Claude Tag**

`@Claude !fast` turns on fast mode for one Slack thread in Claude Tag. It takes the place of the `/fast` command that Claude Code users run on their own machines.

```text
@Claude !fast
```

The command has a prerequisite: an Owner must first allow fast mode. Its scope is the single thread where it is used.